A `go install` of Anthropic's `ant` CLI can succeed silently and still deliver v1 when the goal was 2.0.0 and Claude API version `2026-10-21`. This happens with the old path, `github.com/anthropics/anthropic-cli/cmd/ant@latest`, which continues to fetch the newest v1 release without any warning or error. Under Go's rules, a module at major version 2 or above carries that version at the end of its path. The CLI's module is accordingly `github.com/anthropics/anthropic-cli/v2`, and the working command is:

```bash
go install 'github.com/anthropics/anthropic-cli/v2/cmd/ant@latest'
```